The Enterprise Frontier Safeguards (EFS, in beta) application, which a company starts from a software vendor's link to Anthropic's Verification Portal, is a company-wide application. It is submitted once, whether the goal is EFS or the data retention exemption, under which Covered Models (the models that require data retention) run under the vendor's Legacy zero data retention. A company with more than one Claude organization decides which organization applies, and it makes that decision before opening the link.